Wen is building an internal form that lets museum staff define their own Claude agents. She wants each input box to reject overlong text before anything is sent to Amazon Bedrock.

The beta Create Agent endpoint of Claude Managed Agents on Amazon Bedrock (`POST /anthropic/v1/agents`) has fixed limits that her form can copy:

- `name`, the required human-readable name, is 1 to 256 characters.
- `description`, which says what the agent does, is optional and holds up to 2048 characters.
- `system`, the optional system prompt, holds up to 100,000 characters.
- `metadata`, an optional map of arbitrary keys and values, holds at most 16 pairs, with keys up to 64 characters and values up to 512 characters.

A long set of instructions for a tour-planning agent therefore belongs in `system`, while short labels fit in `metadata`:

```json
"metadata": {"department": "education", "owner": "wen"}
```